**Am I right that the Attio integration for Claude reaches recorded calls too, and not only the CRM's contact and company data?**

You're right, going by the Attio listing in the Claude marketplace. The listing calls this area "meeting intelligence" and breaks it into three abilities: searching call recordings, accessing transcripts, and surfacing key insights. Someone trying to recall what a prospect said could, on that description, have Claude search the recordings and then open the transcript. The tools named for calls and meetings are `search-call-recordings-by-metadata`, `get-call-recording` and `search-meetings`.